Token use at the model provider can come from a task that a new user never wrote. In third-party (3P) deployments of Claude Desktop that have a connector, a plugin, or a marketplace set up, a guided setup runs as the first task, and administrators have no setting to disable it. It follows the question about what kind of work the person does, which v20.3155.1 (2026-12-24) added for anyone opening Claude on a computer for the first time.